**We still run Claude Haiku 4.5 on Amazon Bedrock. The `ant` CLI picks the right API version for each model on its own, doesn't it?**

It doesn't. By default `ant` sends API version `2026-10-21`, and Claude models numbered 4.6 or lower don't support that version on Amazon Bedrock. Claude Haiku 4.5 is in that group, as are Claude Opus 4.6 and Claude Sonnet 4.6, and a request to them that carries this version can come back as a 400 error.

To call one of these models from `ant`, supply the request body on stdin and set `anthropic_version` to `bedrock-2023-05-31` in it. The field in the body looks like this:

```json
"anthropic_version": "bedrock-2023-05-31"
```